**Q: My Zoom RTMS handshake came back with a nonzero status. What do the codes mean?**

A: The manual WebSocket example in the RTMS skill of the partner-built Zoom plugin (anthropics/knowledge-work-plugins) treats `status_code === 0` as a successful handshake and lists these codes:

| Code | Name | Meaning |
|---|---|---|
| 0 | STATUS_OK | Success |
| 3 | STATUS_INVALID_SIGNATURE | Invalid signature |
| 8 | STATUS_DUPLICATE_SIGNAL_REQUEST | Duplicate signaling connection |
| 16 | STATUS_DUPLICATE_MEDIA_DATA_CONNECTION | Duplicate media connection |
| 40 | STATUS_INVALID_RTMS_SESSION_ID | Invalid RTMS session ID |
| 43 | STATUS_INVALID_MEDIA_TRANSCRIPT_SROUCE_LANGUAGE | Invalid transcript source language |

The name for code 43 is written there with the spelling "SROUCE". This is only a partial list, and the example points to its Data Types reference for the complete one.